The build-connector skill, part of Anthropic's Small Business plugin, holds that "a daily CSV that always works beats a live API that breaks quarterly." The skill's explanation is that the business owner's actual requirement is for their morning brief to be right, not for the integration behind it to be elegant. Claude uses this principle when choosing among several build paths that would all connect a tool.